Changing organization policies takes a separate grant from building the bucket when you set up Google Cloud Storage for Enterprise Frontier Safeguards, a beta feature. For the project, either be Project Owner or hold the complete set of `roles/serviceusage.serviceUsageAdmin`, `roles/iam.roleAdmin`, `roles/cloudkms.admin`, and `roles/storage.admin`. Even an owner lacks the role for policy changes, since it isn't included in Project Owner. That role applies on the Google Cloud organization and is named `roles/orgpolicy.policyAdmin`.